The Orshot connector for Claude operates inside the user's own Orshot workspace, according to Orshot's listing in the Claude marketplace. The listing states: "Every action happens in your own Orshot workspace, isolated to your account via OAuth." OAuth is the authorization standard named as the means of isolation, and users authorize with their Orshot account when they set up the connector.